**Since message threads hold the conversation server-side, can I drop my own chat history table?**

Keep it. Message threads, launched in beta on Claude's Messages API on November 2, 2026 with the `message-threads-2026-08-12` beta header, did store the conversation on the server. Each later request therefore sent only the new messages. That storage was short-lived, though, with two limits:

- A thread expired 5 minutes after its last request.
- A thread was deleted no more than 1 hour after its last use.

The expiry was counted from the most recent request, so a six-minute gap between turns was enough for a thread to expire. Any history that your app must show or continue later needs a copy of its own.